**Q: I've written a Pydantic class for the answer I want. Do I paste its fields into the message text so Claude sees them?**

No, hand the class itself to the Anthropic Python SDK. Structured outputs, which make Claude's response follow a JSON schema, are requested with `client.messages.parse`, and your `BaseModel` class goes in the `output_format` argument next to `model`, `max_tokens`, and `messages`:

```python
from pydantic import BaseModel

client = Anthropic()

class APIResponse(BaseModel):
    status: str

response = client.messages.parse(
    model="claude-opus-5-6",
    max_tokens=1024,
    output_format=APIResponse,
    messages=[
        {
            "role": "user",
            "content": "Write an API response: request req_2abc3def has an invalid email.",
        }
    ],
)
```

`APIResponse` is cut down to one field here. The value passed is the class name, `APIResponse`, with no parentheses. The user message only needs to describe the content you want.